# Decision Guide: Annotation, Masking and the PIN in Zoom Cobrowse

A developer building the customer page for the Zoom Cobrowse SDK chooses a settings object and a PIN to show. The Cobrowse get-started guide in the partner-built Zoom plugin for Claude (anthropics/knowledge-work-plugins) offers two sample configurations and one firm rule.

**Which settings object is the starting point?** Either one is passed as the first argument to `ZoomCobrowseSDK.init`. The minimal version has two keys:

```javascript
const settings = {
  allowCustomerAnnotation: true,
  piiMask: { maskType: 'all_input' },
};
```

The version in the complete customer example has three:

```javascript
const settings = {
  allowAgentAnnotation: true,
  allowCustomerAnnotation: true,
  piiMask: {
    maskType: "custom_input",
    maskCssSelectors: ".sensitive-field"
  }
};
```

**Who can draw?** Annotation means drawing on the screen. The minimal object sets only the customer flag, while the complete example sets the flag for both the agent and the customer.

**How are fields masked?** The `piiMask` setting hides fields from agents. The minimal object uses the `'all_input'` mask type with no selectors. The complete example uses `"custom_input"` and names the fields to mask in `maskCssSelectors`, where `.sensitive-field` is only a sample to replace with the page's own selector.

**Which PIN does the customer share?** The guide leaves no choice here. The PIN that the agent uses to join comes from the customer SDK event `pincode_updated`, received with `session.on("pincode_updated", (payload) => ...)`. The authoritative value is `payload.pincode`, and the customer passes it to the support agent. Provisional PIN values from backend or session placeholders should not be shown or relied on.